Lena, a data engineer, runs slow build and test commands through Claude Code and wants control over how long a shell command is allowed to run. She had also been adding MCP servers, external tool servers that Claude Code connects to, through the step-by-step setup interface.

Claude Code 0.2.108 affects both habits. It introduced two environment variables for Bash timeouts, `BASH_DEFAULT_TIMEOUT_MS` and `BASH_MAX_TIMEOUT_MS`, which Lena can set in her environment: one for the default timeout and one for the maximum, as their names indicate. The same release deprecated the MCP wizard interface in favor of other MCP commands, so from 0.2.108 she is meant to use those commands when setting up her servers.